**`New()`, `Create()` and `create()` for memories**

Each of these methods adds a memory to a Claude Managed Agents memory store (beta), and none of them overwrites an existing one.

- Python and Ruby: `client.beta.memory_stores.memories.create()`
- Rust: `client.beta().memory_stores().memories().create()`
- Go: `client.Beta.MemoryStores.Memories.New()`
- C#: `client.Beta.MemoryStores.Memories.Create()`

Go and C# differ on creation but agree on updates, which both spell `client.Beta.MemoryStores.Memories.Update()`. Those two SDKs also capitalize the memory's field names as `Path` and `Content`.